From about 1% to 50% is the fifty-fold rise in autonomous insurance decisions envisioned in Anthropic's customer story on DXC Technology and Claude. An autonomous decision here is one that no person touches or thinks about. The 1% figure is an estimate of the industry's current share, and the 50% figure is a vision, not a measured result. Both come from Bill Pieroni, DXC's Global AI, Strategy & Growth Executive.